**Three steps behind a community Claude plugin listing**

Submission via claude.ai, a pass through automated security scanning, and approval for distribution are the three things said to be true of each listed community plugin for Claude Code and Claude Cowork. The statement applies to every plugin in the list, not a subset. It is made by the README of anthropics/claude-plugins-community, the read-only marketplace mirror on GitHub that is now deprecated.